# Design Note: Reading List for a Protected MCP Server

A team that adds authorization to a Model Context Protocol (MCP) server on an HTTP transport works with existing standards. Eight of them underlie MCP authorization in the 2026-07-28 documentation:

| Specification | Subject |
|---|---|
| OAuth 2.1 | The core authorization framework |
| RFC 9728 | Protected Resource Metadata |
| RFC 8414 | Authorization Server Metadata |
| OpenID Connect Discovery 1.0 | The alternative to RFC 8414 |
| RFC 8707 | Resource Indicators |
| RFC 9207 | Authorization Server Issuer Identification |
| OAuth Client ID Metadata Document | Client IDs that are URLs |
| RFC 6750 | Bearer Token Usage |

Two rows share one subject. An MCP client fetches the authorization server's metadata to learn its endpoints and capabilities. RFC 8414 is the specification for that metadata, and OpenID Connect Discovery 1.0 stands as its alternative.

Resource Indicators, the topic of RFC 8707, is the row to read alongside the `resource` value that a client sends while requesting authorization. On the server side, always validate a token's audience, because a correctly signed token from the same authorization server might be meant for another service. Compare the audience exactly with the server's URL, or with the identifier that the authorization server uses for this server only, and reject a value that several servers share, such as `api`. Use well-tested libraries for this validation rather than custom code.

A design that calls for machine-to-machine authorization or enterprise-managed authorization should add MCP's Authorization Extensions to the list, since they cover those two cases. The full requirements of the standard flow are in the MCP Authorization specification.